Microsoft Entra ID authentication from TypeScript code to Claude in Microsoft Foundry calls for the Azure Identity library, added with `npm install @azure/identity`. That library covers the authentication side only and is installed in addition to Anthropic's SDK. The requests to Claude go through a platform-specific package that Anthropic provides for Foundry, published on npm as `@anthropic-ai/foundry-sdk`:

```bash
npm install @anthropic-ai/foundry-sdk
```